**A baseline for consistent, useful Claude output**

Consistent and useful responses from Claude start with telling it which attributes the output must have, such as its length, structure or content. Almost any prompt benefits from such a list, so it serves as the baseline technique. The name for the list is quality guidelines. The other main form of specificity, process steps for Claude to follow, is especially suited to tasks like troubleshooting and decision making.